**Can a hook stop Claude Code from loading a particular CLAUDE.md file?**

*I want an `InstructionsLoaded` hook that returns `continue: false` whenever a rules file I don't like gets pulled in. Will that work?*

It won't. In Claude Code, `InstructionsLoaded` is the hook event that fires when a `CLAUDE.md` or `.claude/rules/*.md` file is loaded into context, and it has no decision control. A hook on this event can neither block the load nor modify it. Claude Code discards the hook's JSON output fields, including `continue` and `systemMessage`, so returning them has no effect.

The event is meant for watching rather than deciding. Use it for audit logging, compliance tracking, or observability, for example to record which instruction files were loaded during a session.